Sometimes reapplying the setup does not restore a Google Cloud Storage bucket's default key, and sometimes an organization simply prefers a different key for its customer-owned storage under Enterprise Frontier Safeguards (beta). Starting over means a newly named bucket and a new setup file applied from a new empty folder, but that work should wait. The step that comes ahead of it is getting in touch with your Anthropic account team.